**What to spend before deleting a Claude account**

Before deleting a Claude account, a subscriber on a paid plan (Pro, Max, or Ultra) has one balance to use up, since whatever is left is lost on deletion and isn't paid back. The balance in question is usage credits, the purchased funds billed at standard API rates for activity beyond plan limits. Deletion differs from canceling a subscription, which leaves the credits on the account.